**Q: Is there one EFS agreement for us and a second one covering the customers we offer it to?**

Just one. The current terms on the **Enterprise Frontier Safeguards** card in the Verification Portal (portal.anthropic.com) apply to your company's own use of Enterprise Frontier Safeguards (EFS) and to your customers' use as well. Accept them there if you haven't already.

If another terms card shows up in the portal, it isn't a customer half of the EFS agreement; it is for separate terms. After accepting, keep going through the EFS card's setup steps until they send you to the Claude Console, where checking access is the next stage of the Claude Platform setup.